**Q: I just added prompt caching to a brand-new Claude API service. It has no traffic yet, so there are no logs to look at. How do I know caching is working?**

Write a cache probe. That is a small throwaway script, built in whatever language and SDK your project already uses, whose only job is to check whether prompt caching takes effect. Normally you verify caching from the usage numbers of real requests, because reviewing the code is not enough. With no usage history to read, the probe generates those numbers for you: it sends a representative request twice and shows whether the second call read anything from the cache. It makes real, billed API calls, so budget for the tokens.